**I want Claude to read console output from my browser but not navigate anywhere. What does that look like with the SDK browser toolset, in Python and TypeScript?**

Set both members (the toolset's individual tools) in `configs` when you construct the driver. These examples use the beta browser toolset in the Anthropic SDKs and assume `MyBrowser` is your driver class and already implements `read_console`.

Python:

```python
browser = MyBrowser(
    backend, configs={"read_console": {"enabled": True}, "navigate": {"enabled": False}}
)
```

TypeScript:

```typescript
const browser = new MyBrowser(backend, {
  configs: { read_console: { enabled: true }, navigate: { enabled: false } }
});
```

Python passes `configs` as a keyword argument, while TypeScript puts it in an object given as the second argument. The names `read_console` and `navigate` are spelled identically in both languages.